**Q: We've sat through long security-tool rollouts before. How long does Artemis take to set up, and when do you start getting anything useful from it?**

Anthropic's case study on Artemis, a security platform built on Claude, says integration takes less than an hour. Customers begin receiving environment-specific intelligence, meaning findings about their own environment, within minutes of connecting their first data source. The case study gives a second timeframe as well: environment-specific intelligence within 24 hours of initial integration, highlighting security posture gaps and opportunities to optimize cloud spend. The minutes figure is counted from connecting the first data source, and the 24-hour figure from initial integration.